**`strictKnownMarketplaces` and Node.js packages for an administrator-only marketplace**

`strictKnownMarketplaces` restricts which plugin marketplaces Claude Code accepts. If you use it and also deploy a marketplace to a directory that only an administrator can write to, in order to make a plugin's hooks harder to edit, add that marketplace directory to the list. Otherwise Claude Code refuses to register the marketplace. The same setup carries a second chore: when the plugin needs Node.js packages, install them yourself in the plugin's folder inside the marketplace directory.